The Chamelio connector on the Claude marketplace lets Claude look up contracts held in Chamelio, a platform for in-house legal teams, in two ways: by the contract's name or by structured fields. After finding a contract, Claude can read the information Chamelio keeps about it, namely its extracted fields, its summary and its attributes.